**Enforcing a rule before an agent's tool call runs**

Suppose an agent may write `.js` and `.ts` files only to a directory called `custom_scripts`. Enforcing that requires code that sees each tool call ahead of execution and can control or modify it. In the Claude Agent SDK, the mechanism for this interception is called a hook. The TypeScript Hello World example applies exactly this `custom_scripts` restriction, and the hook type it uses to do so is `PreToolUse`.